Alerts from the firewall, the identity provider, and the laptops at a shipyard software vendor all land in one SIEM, the security team's central event system. Claude is the gap: someone checks it separately by hand. A developer is assigned to close it.

The Compliance API can feed events into downstream security tooling, and that includes getting changes on the Security posture page into a SIEM and other security tools. Designing the integration involves three decisions. The developer chooses a feed-consumption pattern for reading the Activity Feed (`GET /v1/compliance/activities`, available to any key with the `read:compliance_activities` scope). He plans SIEM correlation. He decides on a retention approach. Request volume needs a budget too: all `/v1/compliance/*` endpoints share 600 requests per minute for each parent organization, or for each organization in the case of a standalone Claude Console organization.